**How to write up findings with the synthesize-research skill**

The synthesize-research skill, part of the product-management plugin in Anthropic's knowledge-work-plugins repository on GitHub, turns interviews, surveys and feedback into structured insights. It is invoked with a research topic or question:

```
/synthesize-research $ARGUMENTS
```

Its tips shape the written result in four ways.

1. **Limit the number of findings.** A theme is a group of related observations. The skill warns Claude against synthesizing too many of them and holds that 5-8 strong findings are better than 20 weak ones. When the list grows long, keep the strong findings and let the weak ones go.

2. **Support each finding with quotes.** The skill calls quotes "powerful evidence" and has Claude include them generously. Each quote is attributed to the type of participant who said it, not to the person's name.

3. **Mark how sure each finding is.** Confidence levels should be explicit. If only 2 interviews back a point, the skill says it counts as a hypothesis and should not be presented as a conclusion.

4. **End with recommendations someone can act on.** A recommendation needs enough detail to be carried out. The skill's example of a recommendation that fails this test is "Improve onboarding", while "Add a progress indicator to the setup flow" passes it, since it names a concrete change.